**Q: Page 1 charts in the initiating-coverage template's chart list: how many, and which?**

The list calls for three. In the equity research report template of the initiating-coverage skill, in Anthropic's anthropics/financial-services repository, the "Graphics & Charts to Include" list assigns these to page 1:

1. Revenue/ARR growth trajectory, drawn as a line chart covering both historical and projected figures (ARR is annual recurring revenue).
2. A key metrics dashboard, built as a multi-panel chart.
3. Market positioning or margin progression.

The third slot offers a choice between two subjects, and the list specifies no chart type for it. These three are the first entries toward the report's target of 20-30+ charts.